Clipboard text, window titles and whatever is visible on the display all come from a desktop whose content may be trying to steer the model. Code that collects them should check them before passing them on, and should neither run them nor save them as trusted data unchecked. For applications built on the computer toolset (`computer_toolset_20260801`, beta) in the Anthropic Python SDK, this practice is called treating the screen as untrusted, and it accompanies desktop isolation and approval through the `confirm` callback.